A mobile developer picks a session from Claude Code's agent view, and it refuses to open. His teammate saw a similar failure from the command line, but the wording differs, so he wonders whether they have two separate problems.

The cause is the same: the background service, which hosts background sessions, exited before it accepted connections. When the session is opened from agent view, Claude Code prints `Couldn't start the background service` and then gives the same reason, `background service exited before it became reachable`. His teammate's version wraps that reason in `Couldn't reach the background service (...)`.

His message has no error line quoted, only `nothing on stderr`. That phrase appears when the service exited without printing anything, so there was no error text for Claude Code to pass along.